**`"transformations": {"oversized_image": "error"}` on an image block**

`transformations` with `oversized_image` set to `"error"` changes how the Claude API handles an image block that exceeds the called model's long-edge or visual-token (image cost) limits. The setting goes on the image block itself:

```json
"transformations": {"oversized_image": "error"}
```

Ordinarily such an image is resized silently. With the setting present, the request returns a 400, and the error names the size that fits, which is the size to resize to before sending again.